Two days are blocked out on a surf-forecast app's calendar for writing a relay: a process that would receive requests from the agent, add the tide-data provider's key, and pass the answers back. The agent runs on Claude Managed Agents in a cloud environment and only needs to call the provider from its shell.

One check comes before that work. For cloud environments, the first-class way to supply such a key is a vault `environment_variable` credential. The agent's shell holds only an opaque placeholder, and the real value is swapped in at egress, as the request leaves.

The relay, built as a host-side custom tool, is the right choice only when the vault credential doesn't fit: in self-hosted sandboxes, where it is not yet supported, with clients that reject the placeholder through local format validation, for secrets that must never leave your infrastructure, or for calls needing host-side binaries.